**"Cite your sources" isn't needed with search result blocks**

An instruction such as "cite your sources" is unnecessary when a question goes to the Claude API with citation-enabled search result blocks. These blocks, of type `search_result`, carry retrieved documents and include this Python entry:

```python
"citations": {"enabled": True}
```

With that setting on every block, Claude adds a citation on its own wherever its answer uses a search result. A customer's question, such as "How do I return an order?", can be sent without extra words.